**Which cache-safe change needs an opt-in?**

Start from what has to change in the running Claude API conversation. New instructions, sent as `{"role": "system", "content": "..."}`, require no beta header. Adding or removing a tool takes either `inline-tools-2026-09-15` or `mid-conversation-tool-changes-2026-07-01`. A reminder meant for a single turn, marked with `clear_at`, takes `mid-conversation-system-clear-at-2026-08-21`. A different effort level takes `mid-conversation-output-config-2026-07-01`. These forms keep the prompt cache valid and are gated separately, so check both the header and the model list for the one in use.